# Comparison: four ways to restrict Claude's tools in a live conversation

An agent on the Claude API may need fewer tools for a moment or for good. On models with preserved thinking, such as Claude Opus 5.5 or Claude Haiku 5.5, earlier thinking can become invalid when the content sent before it changes. The `tools` array comes before all of a conversation's thinking, so the four approaches below have very different results.

| Approach | Scope | Effect |
|---|---|---|
| Edit the `tools` array | From that request on | Existing thinking becomes invalid, unless the tool is a deferred one |
| Set `tool_choice` to `none` | One request | Tool use is off, and `tools` is resent as it was |
| Append a system message with a `tool_removal` block | Removes a tool mid-conversation | `tools` stays fixed; the request needs the beta header for that case |
| Refuse the call in your tool-running code | Whatever your code decides | The limit holds whether or not Claude follows an instruction |

The first row covers small edits too. Rewording a single sentence in a tool's description counts as changing the tool.

For a single request that should produce only text, add this field and leave the array alone:

```json
{ "tool_choice": { "type": "none" } }
```

The `tool_removal` block has a counterpart, `tool_addition`, which travels the same way: in an appended system message, with the matching beta header. It is also the method for an MCP server or plugin that connects after the conversation has begun.

The last row differs in kind. Telling Claude in a system message that the session is read-only does not guarantee compliance, so a limit of that sort belongs in the code that executes the tools.